**When no alert arrives from an SSH host**

A turn in a Claude Desktop SSH remote session can sit stalled without any alert if one of its tool calls is waiting for a check that Claude Desktop itself performs. No permission-prompt alert goes out for that call, and the finished-turn alert comes later, by as much as a week per wait when the tool is set to `ask`. The Claude Code hook that is skipped is `Notification`, and the one that is held back is `Stop`.